The recipe titled "Dreaming with a dynamic workflow" in the Claude Cookbook offers a do-it-yourself alternative to built-in Dreams, the Claude Managed Agents feature (research preview on the Claude API) that curates agent memory from past sessions. Following it, a developer builds a custom dream with self-chosen prompts and models. The developer also settles when the dream runs, which transcripts it reads and what it does with them. The recipe is at https://platform.claude.com/cookbook/managed-agents-cma-dreaming-with-a-dynamic-workflow.